A complex financial dashboard is better requested from Claude as several focused workbooks than as a single complicated one. Profit and loss could go into `financial_pnl.xlsx`, the balance sheet into `balance_sheet.xlsx` and the KPIs into `kpi_dashboard.xlsx`. Where one combined file is required, pandas or openpyxl can merge them in code. The Claude Cookbook's financial applications notebook (October 15, 2025, `claude-sonnet-5-5`) gives this advice for the Excel Skill, `xlsx`, and also suggests creating and enhancing files one after another, which it calls the pipeline pattern.